A second-hand furniture marketplace lets Claude research comparable prices for each item, and the owner allows about five dollars per job. The developer's workaround is a prompt line asking the model to be frugal.

A Claude Managed Agents session budget is the hard, platform-enforced, dollar-denominated cap on one session. It can only be added at session creation, and its amount is an integer string in cents. In Python:

```python
session = client.beta.sessions.create(
    agent=AGENT_ID,
    environment_id=ENVIRONMENT_ID,
    budget={
        "type": "limit",
        "max_list_cost": {"amount": "500", "currency": "USD"},  # $5.00
    },
)
```

Consumption is priced at public list rates, and `USD` is the only currency. At the cap the session goes `idle` with `stop_reason: budget_reached`. The request that crosses the cap completes, so the total can overshoot by one model request per running thread, or further with async tools still open. The Messages API `task_budget` is different: advisory and counted in tokens.